**Seeing whether a retry was credited**

An online tutoring service on claude-opus-5-5 retries refused requests on another model and passes along the token from the refusal. Its cost dashboard has no field showing how each redemption went. The requests use the beta `fallback-credit-2026-06-01`.

Fallback credit on the Claude API needs one of four betas on the request that might be refused and one on the retry:

- `fallback-credit-2026-07-01`
- `fallback-credit-2026-06-01`
- `server-side-fallback-2026-07-01`
- `server-side-fallback-2026-06-01`

The two requests don't have to use the same one. All four return the token fields on a refusal. Only `fallback-credit-2026-07-01` supports the object form of the token and the outcome, which is the `usage.fallback_credit` object in the response. The tutoring team should move to `fallback-credit-2026-07-01` and have the dashboard read `usage.fallback_credit` from the retry's response.